**`docker compose run --rm -T setup`**

This short form reruns setup for a Claude Enterprise MCP tunnel on Docker Compose when setup needs no token, as with your own certificate authority (CA). Run it from the deployment directory on the first host only:

```bash
docker compose run --rm -T setup
```

If you got a new setup token, or setup needs one, use the prompting version instead:

```bash
(
  printf 'Setup token: '; read -rs API_TOKEN; echo
  export API_TOKEN
  docker compose run --rm -T -e API_TOKEN setup </dev/null
)
```

On research preview tunnels, release 3.0.0 or later applies.